**Q: I configured our enterprise IdP in the web Inspector's Client Settings. Do I have to redo all of that for the terminal version?**

No, the two clients share that file. The MCP Inspector TUI reads install-wide settings, such as the Client ID Metadata Document (CIMD) and the enterprise identity provider (IdP), from `~/.mcp-inspector/storage/client.json`, which is what the web client's **Client Settings** dialog writes. To use a different file, pass `--client-config` or set `MCP_CLIENT_CONFIG_PATH`.

Per-server OAuth fields are kept elsewhere, in the catalog that lists your servers. The TUI applies those automatically: a static client id and secret, scopes, and the enterprise-managed flag.